Sofia has a login service with broken tests and lint warnings. She wants to tell Claude Code what "done" looks like once and have it start right away, without writing a second message that repeats the same instructions.

In Claude Code she runs `/goal` followed by the condition she wants satisfied:

```text
/goal all tests in test/auth pass and the lint step is clean
```

Setting the goal starts a turn immediately, with the condition itself as the directive, so no separate prompt is needed. After each turn a model checks the condition, and Claude continues if it is not yet met. While the goal is active, a `◎ /goal active` indicator shows how long it has been running.

Her permission mode stays as it was. In Manual mode, Claude still asks before tool calls her settings don't already allow, such as the test command.